**A High risk session from last week didn't pause the agent**

*We have automatic pause on in self-hosted Claude Managed Agents. Today's risk detection check rated a five-day-old session High risk, and the agent kept running. Why?*

The session is too old to count. A **High risk** session counts toward automatic pause only if it was created in the last 24 hours, even though checks review sessions from the last 28 days. A session that has been dismissed doesn't count toward automatic pause either.

If you expected a pause for a newer session, confirm that the feature is really on, because only an administrator can turn on automatic pause. When risk detection does pause an agent, it sends an email.